Written project instructions in Claude Code are read and attempted, with no promise that Claude complies strictly, and vague or conflicting ones are especially at risk. These instructions reach Claude in a user message placed after the system prompt; they aren't included in the system prompt itself. That is how Claude Code delivers the content of CLAUDE.md, the markdown file where you write persistent instructions.